**My batch create call failed. Where in the response do I find the specific reason?**

When `POST /v1/messages/batches`, the Claude API endpoint that creates a Message Batch, fails with one of its endpoint-specific errors, read `error.details.error_code` in the response body. That field holds a string such as `organization_on_hold` or `linked_billing_required`. The HTTP status alone won't always identify the problem, because four of this endpoint's codes share status 400.

Your handler also needs a fallback. Like any API method, the endpoint can return the general HTTP errors as well, so don't assume that every failure maps to one of the endpoint-specific codes. Check for `error.details.error_code` first, and handle the general HTTP errors separately.